# Decision guide: app key or Claude Code managed settings?

An organization running Claude Desktop on 3P may also deploy its own Claude Code `managed-settings.json`. In general, the app's always-applied keys, which reach the Claude Code process as environment variables or launch options in every Code session, cannot be overridden by that file or by user-level Claude Code settings. Four keys interact with the file in their own ways.

**Turning Auto mode off.** `autoModeEnabled` controls Auto mode in Code sessions. A separately deployed managed-settings file is also able to switch the mode off, so check both places when Auto mode is unavailable.

**Picking the classifier model.** `autoModeClassifierModel` names the model for the safety check that Claude Code has built into Auto mode, until that check ends. If Claude Code managed settings set `CLAUDE_CODE_AUTO_MODE_MODEL`, that value can take priority over the app key.

**Removing bypass permissions mode.** Either route works. With `disableBypassPermissionsMode`, the app no longer offers the mode, and a session asking for it opens in a stricter permission mode. This holds regardless of Claude Code managed-settings precedence, but it needs Claude Desktop 1.46388.1 or later. Setting `permissions.disableBypassPermissionsMode` to `"disable"` in a separately deployed managed-settings file also removes the mode.

**Skipping the Web Fetch domain check.** The app key `skipWebFetchPreflight` turns off the domain check that Claude Code's Web Fetch makes against `api.anthropic.com`. Here the file wins: when a separately deployed managed-settings file sets `skipWebFetchPreflight`, its value takes precedence.

| Goal | Role of the separate managed settings |
| - | - |
| Auto mode off | Can also turn it off |
| Classifier model | Can take priority |
| No bypass mode | Also removes it |
| Web Fetch check | Takes precedence |